# Fact-checking a slide deck on Claude model upgrades

A draft deck argues for upgrading every Claude workload. Four of its claims need edits.

**Slide 2: "Every upgrade is cheaper per solved task."** Overstated. On Anthropic's coding benchmarks, no upgrade within a model family solved fewer tasks, and most cost less per solved task. Two exceptions on SWE-bench Pro problems cost more and solved more: Claude Opus 5 against Claude Opus 4.8, and Claude Fable 5.2 at `high` effort against Claude Fable 5.1.

**Slide 3: "Newer models never score lower."** This fails outside coding. On a research benchmark, Fable 5.2 cost less per task than Fable 5.1 at each effort level and scored lower. The earlier step, Claude Fable 5 to Fable 5.1, kept about the same SWE-bench Pro subset score at default effort for 43% less per solved task.

**Slide 5: "Budget for a 78% saving on Claude Opus 5.5."** The 78% is the drop per solved task from Claude Opus 5 on the SWE-bench Pro subset, where an agent works alone on one written task and tests check the result. On typical workloads the saving is 40%.

**Slide 6: a chart of cost per token.** Replace it. Claude 4.7 and later models use about 30% more tokens for the same text, which biases that chart against them. Cost per solved task is the right axis, and Terminal-Bench 3, another test-checked single-agent benchmark, illustrates it well. At `high` effort, Claude Opus 4.7 solved 7% at $183 USD per solved task, Opus 4.8 solved 15% at $63 USD, and Opus 5 solved 41% at $28 USD, a 56% saving on the last step. Where older models mostly fail, the pass rate decides the saving.